An open FAIL, a question not yet asked, owner decisions and open items, escalation, old saved items and background agents can all bear on the next step in a session. The Abo Fles plugin, listed in the Claude marketplace, gives a single prioritised line about such matters, based on the ledger, the memo and the context size. Its listing assigns this to:

```
/guide
```